Priya leads a support team at a furniture retailer and has been asked to show twelve agents how to write requests to Claude, Anthropic's AI model. She has ten minutes in a team meeting and needs one idea that people will remember, since a long checklist would be ignored.

The recommended starting picture for prompt design, the craft of writing instructions for Claude, is to think of Claude as a newly-hired contractor. Priya can ask her agents to imagine briefing someone on their first morning. That person has never met the team, seen the ticket or heard of the company's return rules. Claude is in the same position, with no context about the user, the task or the organization. Each agent should therefore write the kind of briefing a new contractor would need, with very specific instructions about exactly what Claude should do.